**Why does my Claude Code prompt hook fire when I haven't typed anything?**

I attached a script to `UserPromptSubmit`, believing it only reacts to my messages. Separately, is there a way to stop a typed command from turning into a prompt?

**Answer:** The name suggests a narrower trigger than it has. `UserPromptSubmit` fires when a prompt is submitted, before Claude processes it, and it also fires on turns that Claude Code starts on its own. Your script should expect both situations.

For the second question, look at a different hook event, `UserPromptExpansion`. It fires at the moment a user-typed command expands into a prompt, before that prompt reaches Claude, and a hook on this event can block the expansion.